`username` and `password` are the two fields of a `basic` Bundle credential, which sends them with HTTP Basic authentication. In the Claude Tag API (beta, Claude Enterprise organizations only), both are required and both are secret, so responses leave them out. `password` may be an empty string, though the field remains required. Some services take their API key in `username`:

```json
{
  "auth": {
    "type": "basic",
    "username": "YOUR_API_KEY",
    "password": ""
  }
}
```